A developer building a progress bar for a site-audit agent wants to highlight the step that the background job has just reached. The event announcing a new step gives him an identifier, not a readable label.

The label is on an earlier event. In the beta Claude Managed Agents API, a workflow run is background work started by the session's agent, and `workflow_run.phase_started` marks the run's plan entering a phase. Its `workflow_run_phase_id` matches an `id` in the `phases` array of that run's `workflow_run.created` event, where each phase also has a `name`.

He stores `phases` when `workflow_run.created` appears, keyed by `workflow_run_id`, and looks up each `workflow_run_phase_id` there to display the phase's name. Both event types come from `GET /v1/sessions/{session_id}/events`, where `types[]` accepts `workflow_run.created` and `workflow_run.phase_started` as filter values.